**I'm drafting the on-call runbook for an agent that uses the Claude API's tool search tool. What does each failure code mean, and which one signals a slow search?**

A failed search reports an `error_code` inside a `tool_search_tool_result_error` object, and the API defines four values:

* `invalid_tool_input`: the search input was invalid, such as a malformed regex or a pattern longer than 200 characters.
* `unavailable`: the search couldn't run.
* `too_many_requests`: the rate limit for tool search operations was exceeded.
* `execution_time_exceeded`: this value is defined, but tool search doesn't return it.

A search that times out is reported as `unavailable`. The same code appears when the service is unavailable, so your runbook entry for `unavailable` should cover both causes.